Claude itself can do part of the work of upgrading a codebase to Claude Sonnet 5.6. To learn what would fail without any file being modified, send a request that ends with an instruction not to edit:

```text
/claude-api list what breaks moving to claude-sonnet-5-6. Don’t edit code.
```

To have Claude migrate the existing project instead, ask for that directly:

```text
/claude-api migrate this project to claude-sonnet-5-6
```

In each case the entry point is the same command, `/claude-api`, followed by a plain-language instruction.